"Building a moderation filter with Claude" is a Claude Cookbook recipe by Alex Albert, published March 3, 2024. It shows how to use Claude to build a content moderation filter for user-generated text. Its key idea is that the moderation rules and the categories are written directly into the prompt sent to Claude. Because the policy lives in the prompt, a developer can customize the filter easily and experiment with different rules by rewording that text.